A department head has been burned by packets where the plan lists five problems and the worksheet has six, or the closing question changes wording between pages. She asks what guards against that in Claude's lesson materials.

Before handover, Anthropic's k12-lesson-plan-creation skill (repository anthropics/k12-teacher-skills) tells Claude to read the Claude Docs and the artboards (printed pages) back, compare them with the content file `lesson.json`, and fix any mismatch. Student pages should set the same tasks as the plan: the same number of tasks, with the same numbers, reading level and level of thinking. Everything a student page uses should be named in the plan's materials list and in the phase that uses it. The exit ticket should read the same everywhere. A figure or number line the plan talks about must be there to see, in the Doc or on the Teacher figures page.